Two treatment groups, several hospitals, and a worry that older patients could pile up in one group: a biostatistician wants the draft protocol to say exactly how participants get assigned. For a randomized trial, the clinical-trial-protocol skill in Anthropic's anthropics/healthcare repository tells Claude to specify this in protocol Section 6.4. The procedure may involve a computer-generated randomization schedule, permuted blocks or stratified randomization. The allocation ratio between groups is stated, such as 1:1 or 2:1. Stratification factors are listed if applicable, with examples of age <65 vs ≥65, disease stage and site, which speak to her concern. Claude must also name the system used: an Interactive Web Response System (IWRS), an Interactive Voice Response System (IVRS), or sealed envelopes. The skill warns that its generated protocols do not substitute for professional biostatistician review.